**What does `speed` mean on an agent's model in `anthropic_beta_agents`, and does every model allow the quicker setting?**

`items.model.speed` is the inference speed mode, a read-only String in this data source from the Anthropic Terraform provider (public beta). It has two available values, `"standard"` and `"fast"`, and it defaults to `standard`. The `fast` mode provides significantly faster output token generation at premium pricing. Not all models support `fast`, and an invalid combination of model and speed is rejected at create time.

```hcl
data "anthropic_beta_agents" "all" {}

output "fast_agent_ids" {
  value = [for a in data.anthropic_beta_agents.all.items : a.id if a.model.speed == "fast"]
}
```